Before trusting a joined dataset for costing, a manufacturing engineer wants to know how fresh it is and what was changed. The data quality report from the `data-consolidate` skill in Claude for Manufacturing carries:

- each source's freshness and coverage window
- row counts in versus joined, per entity
- every normalization rule applied, and what it touched
- every integrity flag raised, by name and count, with example rows
- what each finding means for the plant, in one line
- the reconciled figures block, giving each count with the filter that produced it

Where routings or actuals were read, it adds each time-unit flag with both units named, each work center with no cell, and each `probable_standard` row (hours that look like a posted standard) with the arithmetic that set it. If the routing tab is missing, the report names it as missing.